**Files that pass or skip inspection in Claude Desktop 18.57950.2 and later**

An organization's identity provider address is allowed in the `credential_source.url` field of a Google credentials file, and files produced by Google's own tools are accepted. Some files aren't inspected at all: on macOS and Linux, that covers a file that root alone can modify, located in folders where root alone has write access. These allowances are part of the credentials file check that Claude Desktop on 3P applies, from version 18.57950.2, with Google Cloud's Agent Platform (formerly Vertex AI).